**Decision guide: in-memory or disk-backed sessions in the Claude Agent SDK (Python)**

A session is what lets a second message build on the first. The Claude Agent SDK offers two ways to keep one, and each corresponds to a mode in the OpenAI Agents SDK.

| OpenAI Agents SDK mode | Where the history lives | Claude Agent SDK equivalent |
|---|---|---|
| `result.to_input_list()` plus re-sending | Client memory | Reuse one open `ClaudeSDKClient` |
| `conversation_id` | Server side, survives process restarts | `resume=session_id`, written to local disk, survives restarts |

**Choose the open client when the whole conversation fits inside one process.** Keep the `async with` context open, consume the first turn's stream, and call `.query()` again. You re-send no history, but the conversation dies when the process does. Here `expense_options` is the agent's `ClaudeAgentOptions`.

```python
async with ClaudeSDKClient(options=expense_options) as client:
    await client.query("Lunch with Acme, $47")
    async for _ in client.receive_response():
        pass  # consume the stream
    await client.query("What about $90?")
    turn2 = [m async for m in client.receive_response()]
```

**Choose `resume` when the process may restart between turns.** Every run produces an ID on `ResultMessage.session_id`. Store it and pass `ClaudeAgentOptions(resume=session_id, ...)` on the next run. If all other settings stay the same, copy them with `dataclasses.replace`, and the new client continues the earlier conversation from disk:

```python
from dataclasses import replace

resume_opts = replace(expense_options, resume=session_id)
async with ClaudeSDKClient(options=resume_opts) as client:
    await client.query("What about $90?")
    turn2 = [m async for m in client.receive_response()]
```

**Check where the next turn will run.** The match with `conversation_id` is not exact. A resumed transcript lives on the local filesystem, not on Anthropic's servers, so it is durable across restarts but not across machines.